**Oak National Academy's Full Library Compared with Its Claude Connector**

Oak National Academy's teaching resources for England's national curriculum can be reached in two ways: directly at thenational.academy, or through the Oak National Academy connector inside a conversation with Claude.

**Coverage.** Oak's Claude marketplace listing describes an extensive library of curriculum-aligned lessons and resources. By that account, it covers every national curriculum subject across Key Stages 1 to 4 (the curriculum's phases), with planning for progression from phase to phase and cross-curricular links between subjects. The full library is at thenational.academy. The connector offers slightly less, since a small amount of content is unavailable through it owing to copyright and licensing restrictions.

**Means of access.** On the website, a teacher explores the library directly. Through the connector, Claude reaches the content by way of tools, which are named operations. The general ones are `browse-curriculum`, `explore-topic`, `fetch`, `download-asset`, `get-curriculum-model`, `get-changelog` and `get-changelog-latest`.

Other tools are named for parts of the curriculum's structure. For key stages there are `get-key-stages`, `get-key-stages-subject-units`, `get-key-stages-subject-lessons`, `get-key-stages-subject-questions` and `get-key-stages-subject-assets`. For programmes there are `get-programmes`, `get-programmes-units`, `get-programmes-questions` and `get-programmes-assets`.

**Data.** For the connector route, Oak makes a specific statement: "Oak does not store your personal data or your pupils' information through this connection."